A new hire in a finance team is midway through pairing invoices with crypto payments when three side questions come up. He wants to disconnect the old accounting system, hear in plain words what one odd transaction did, and get a block explorer link into the ledger.

The TRES Finance plugin's `tres-invoice-bill-matching` skill for Claude Code counts all three as out of scope, since it is meant only for explicit AP/AR (accounts payable and receivable) matching or closing. It tells Claude to redirect politely and names a skill for each request:

- Connecting or revoking the ERP itself goes to `tres-settings-management`.
- Explaining a transaction in narrative form goes to `tres-tx-story`.
- Importing an explorer link into the ledger goes to `tres-explorer-tx-to-ledger`.